A DevOps engineer at a nonprofit has a container of agent memories on Amazon Bedrock that was created outside Terraform. She wants to manage it as code from now on without creating a second one.

The `anthropic_beta_bedrock_memory_store` resource of the Anthropic Terraform provider supports import through the `terraform import` command. The command takes the resource address, made of the resource type and her label, followed by the memory store's ID. That ID is the unique `memstore_...` value. With this block in her configuration:

```terraform
resource "anthropic_beta_bedrock_memory_store" "donors" {
  name = "User Preferences"
}
```

she runs the following, putting the real ID in place of the placeholder:

```shell
terraform import anthropic_beta_bedrock_memory_store.donors '<memory_store_id>'
```

The import argument is the ID, not the store's name, and the label after the dot matches the label of her resource block.